**Logins break after a signing-key change**

Every quarter, a freight-rail scheduling team replaces the keys its identity provider uses to sign tokens. They once pasted the public keys into their Anthropic issuer settings. The morning after the swap, their Claude API delay-report job gets `401 authentication_error`.

Workload Identity Federation verifies each JWT against the issuer's JSON Web Key Set (JWKS). The exchange returns this 401 when the JWKS fetch failed, when the JWKS is stale, or when the signing key is absent from it. The remedy depends on the issuer's JWKS mode:

| Mode | Action |
| --- | --- |
| `inline` | Update the issuer with the rotated keys. |
| `discovery` or `explicit_url` | Confirm the JWKS endpoint is reachable on port 443. |

Pasted keys mean `inline` mode, so this team must update the issuer, and that step belongs in its rotation checklist.